A freelance consultant wants her slides to look current without committing to any strong color. She needs something neutral that would suit many kinds of audience, and she is browsing Anthropic's anthropics/skills repository on GitHub, where skills are folders of instructions, scripts and resources that Claude loads dynamically for specialized tasks.

The theme-factory skill in that repository includes a theme called Modern Minimalist. Its file describes it as "a clean and contemporary theme with a sophisticated grayscale palette for maximum versatility." That matches her need: the palette is built from grays and white, and versatility is the stated aim. She can read the theme's definition at this path in the repository:

```
skills/theme-factory/themes/modern-minimalist.md
```